**Does my choice of worker have any bearing on the built-in tools a self-hosted Managed Agents session gets?**

Yes, because the worker is what supplies them. In a self-hosted Claude Managed Agents environment, the worker is the process you run to pick up work and execute tool calls, and the built-in tools come from one of three places:

- the default set of `EnvironmentWorker` (Python, TypeScript and Go SDKs),
- `beta_agent_toolset(env)`,
- the fixed set that the `ant` CLI provides.

A `cloud` environment is different: there the built-in tools are provided via `agent_toolset_20260401`. Even when self-hosting, `web_search` and `web_fetch` execute on Anthropic's servers.